For new slides to come out in a client's or company's layouts, fonts, and colors, the order of steps matters: apply the template, then request the content. Claude takes those design elements from the slide master of the deck that is open. Putting the template in place first is one of the best practices for the Claude for PowerPoint add-in.